`response_inclusion`, available on the Claude API web search tool from `web_search_20260318` on, can drop search blocks consumed by completed code execution calls, but two kinds of result are outside its reach. Results of direct web search calls always come back in full. So do results from code execution calls that paused before completing. The API keeps them so the developer can send them back in the next request.